Which workspaces stand between you and deleting an end customer's user profile on Claude Platform? Someone with admin access can find out by paging through the Admin API's workspace list to the end. Claude Platform on AWS users need a listing for every AWS account and region in use. The value to match is the profile's `uprof_` ID, and it appears in each workspace's `user_profile_id` field. That field goes on showing the ID on archived workspaces after the profile is deleted, and there's no way to clear it.